**File size limit in a Cowork project?**

*How big a file can Claude read in a Cowork project? I have a 30 MB export and an 80 MB one.*

In a Cowork project, which bundles local folders, instructions, links, and memory for a recurring area of work, Claude reads individual files up to 50 MB. Your 30 MB export is within that limit. The 80 MB one is over it.

The 50 MB figure applies to each individual file. If Claude needs the data from the larger export, give it a smaller file, for example by splitting the export into parts that each come in at 50 MB or less.